**Is the Problems section of a 3P update just for bugs?**

It is broader than that. The internal-comms skill in Anthropic's anthropics/skills repository defines Problems, the third section of a 3P (Progress, Plans, Problems) update, as anything that is slowing the team down. Bugs qualify, along with blockers that keep the team from moving forward, but the examples go beyond technical trouble. Having too few people counts as a problem, and so does a deal that fell through. The test is whether the item is holding the team back, regardless of whether it involves software.